**Q: I was browsing the Claude marketplace and came across something called Taskrabbit Booking Assistance. I'm pretty new to all this. What is it actually for?**

Taskrabbit Booking Assistance is a listing on the Claude marketplace, at claude.com/marketplace/plugins/taskrabbit, meant for finding and booking local Taskrabbit services. Its tagline reads "Find & book local Taskrabbit services near you." The listing describes the product as a Taskrabbit MCP connector, where MCP stands for Model Context Protocol and the connector supplies tools that Claude can use. According to the listing, this connector lets Claude check whether a Taskrabbit service is available in the user's location and what it costs there. The page has an "Add to Claude" button.